**A server sent me `"ttlMs": 0` with its prompt list. I assumed zero meant "never expires," like some cache settings I've used. Right?**

It means the opposite. In a Model Context Protocol (MCP) 2026-07-28 `prompts/list` result, `ttlMs` is the server's caching hint in milliseconds. With a value of 0, the response SHOULD be regarded as stale straight away, and your client MAY fetch it again each time it needs the result. With a positive value, the client SHOULD treat the result as fresh for that number of milliseconds, counted from the moment it received the response. A list delivered with `"ttlMs": 600000` therefore stays fresh for ten minutes after arrival.